**The `plugin-authoring` skill**

`plugin-authoring` is a built-in Claude Code skill that Claude uses to write mods, which are plugins whose JavaScript or TypeScript functions run on Claude Code events. It loads in either of two ways: Claude can load it when you ask for a mod, or you can load it yourself at the Claude Code prompt:

```text
/plugin-authoring
```

The request itself is a plain description typed in an interactive session. Use Claude Code v2.1.287 or later.